**Q: What's Project Glasswing?**

Project Glasswing is a limited access program that Anthropic launched earlier in 2026. Its purpose is to give the defenders of the world's critical infrastructure a head start on securing their codebases. Organizations in the program have put Claude Mythos models to work on the systems they defend. Two participants, Comcast and Booz Allen, described their experience in an Anthropic article dated October 6, 2026, titled "How Comcast and Booz Allen use Claude Mythos to find exploit chains and secure their codebases." Both companies used Claude Mythos Preview in their security assessments.